**Q: Where does claude-for-legal's regulatory feed watcher get my settings from?**

The `reg-feed-watcher` skill, part of the regulatory-legal plugin in anthropics/claude-for-legal, tells Claude to load them from this file before doing anything else:

```
~/.claude/plugins/config/claude-for-legal/regulatory-legal/CLAUDE.md
```

Four things come from it. The watchlist names the regulators you follow. The materiality threshold decides which items are worth reporting. The feed configuration lists sources such as regulator RSS URLs. The digest output path is read too, if one has been set. The plugin's first-run command, `/regulatory-legal:cold-start-interview`, asks which regulators you watch and learns what "material" means to you, and you can also edit the file directly.